`${CLAUDE_PLUGIN_ROOT}/providers/` is the directory that the estate-and-tax-brief skill, in Anthropic's Claude for Financial Advisors plugin, tells Claude to list before the first call of any read it finishes inline, meaning a data read Claude performs itself after a subagent dispatch failed to deliver. If the directory holds a folder named for the system being read, Claude is to read every file in that folder and follow it for the whole read. The dispatched read would have followed the same provider file.